**Inspector** is the name of the five-tab side panel in the Console session viewer, where Developers and Admins (and no other roles) examine Claude Managed Agents sessions without code. Its tabs are **Session**, **Events**, **Tools**, **Resources** and **Threads**. The keyboard shortcut that toggles the panel is `d`. The viewer itself is under **Managed Agents** -> **Sessions** in the Console sidebar.